A patent-search tool has two backends, one on the Claude API and one on Claude Models on Google Cloud. Its author likes Claude Mythos Preview and wants both backends to tell the model how many tokens a search may consume, so that it reports its findings before running long.

Task budgets provide that advisory allowance. They are in beta on the Messages API, set in `output_config.task_budget` with the header `task-budgets-2026-03-13`. For Claude Mythos Preview, though, only the Claude API lists support. Claude Platform on AWS, Claude Models on Google Cloud and Microsoft Foundry do not include it. The Claude API backend can use Mythos Preview with a budget. The Google Cloud backend needs a different model for this feature, and Claude Mythos 5.2, Claude Mythos 5.1 and Claude Mythos 5 are all supported there.